**Both Safety Cases and Safety Notices land in one queue for us. How do I tell the objects apart?**

Check `type`. Claude Platform's Safety Cases API (beta) returns a Safety Case as a `compliance_review_case` object, with an ID such as `rvc_01Hq3Zt8KpWv5NcR2yLbXs7D`. A Safety Notice, which is a message from Anthropic, arrives as a `compliance_review_notice` object, with an ID such as `rvn_01Jt5Yw2MnQx8VbK4zRcHd6F`.

Lists of either kind share one envelope: `data` holds the objects and `next_page` drives paging. When a worker needs a single Safety Case, it can fetch it directly:

```
GET /v1/compliance/review/cases/{case_id}
```

Send the `anthropic-version` header with that request, as with every request to this API.